Six squads at a furniture retailer share a single build machine. The squad behind the room-planning assistant occasionally needs organization-wide changes, and someone suggests leaving a permanent admin secret in that machine's environment. Their configuration also runs provisioners and pulls in providers from other vendors.

Guidance for the Anthropic Terraform provider says not to keep a long-lived organization admin credential on a shared runner. Provisioners, external data sources, and other providers in the same configuration can read credentials from the environment, so the secret would be open to more than the Anthropic provider.

On the Claude API, the squad has alternatives. An organization admin can apply the change at a terminal after `ant auth login --profile admin --scope org:admin`. For automation, a Workload Identity Federation profile can manage organization resources when its rule grants `org:admin` and targets a service account whose `organization_role` is `admin`.